**The `archive` form field**

`archive` is the form field that carries the plugin marketplace `.zip` in a request to the Claude API's Validate Plugin Marketplace Archive endpoint, `POST /v1/organizations/plugin_marketplaces/validate_archive`. The request uses `Content-Type: multipart/form-data`, and the zip goes in as a file. In curl the relevant options are:

```bash
-H 'Content-Type: multipart/form-data' \
-F 'archive=@/path/to/archive'
```

The file may be at most 32 MB; a larger one gets a 413. A part without a filename, a second archive part, or any other form field gets a 400. The endpoint is limited to Claude Enterprise organizations without HIPAA readiness enabled.